**What a hook callback returns in the Python Agent SDK**

A hook callback in the Claude Agent SDK for Python returns a dictionary in one of two shapes. The synchronous shape, `SyncHookJSONOutput`, can hold control fields, decision fields and event-specific data under `hookSpecificOutput`, all of them optional. The other shape is `AsyncHookJSONOutput`, which defers hook execution. Taken together, the two types form the union named `HookJSONOutput`. The callback below returns the synchronous form.

```python
async def deny_tool(input_data, tool_use_id, context):
    return {
        "hookSpecificOutput": {
            "hookEventName": "PreToolUse",
            "permissionDecision": "deny",
        }
    }
```